A developer reading the plugin's instructions wants to understand how account data must be shaped when holdings arrive partly as percentages and partly as dollar amounts. In Anthropic's Claude for Financial Advisors plugin, the portfolio-rebalance-review skill sets three rules for building the portfolio saved to the analytics platform. Weights and market values are never mixed within an account. Weights are expressed as fractions that sum to 1.0 against a per-account value. And a figure that Step 1, the step that pulls performance and holdings, didn't gather is treated as a question for the advisor rather than a number for Claude to fill in. So if an account's value or a position's weight is missing from the gathered data, the skill directs Claude to ask the advisor for it instead of supplying one.